A list of three article links sits in a developer's configuration, and Claude is supposed to read each page before drafting a comparison. No searching is required, because the addresses are already in hand. What the Claude API request needs is a way to retrieve the content at those exact URLs and have it read. On Claude Platform, that job belongs to the web fetch tool.